No credit card and no paid Akil plan are needed to start exploring New York City public records in Claude through this marketplace plugin, because connecting costs nothing. That applies to the plugin's own terms, and Claude may still have plan or workspace requirements of its own. The plugin offered on these terms is Akil — New York City.